A board-game rules assistant written in C# requests `claude-opus-5-6` and receives a 404 with the type `not_found_error`. The developer has wrapped the call in a retry loop and begun trying prefixes on the model name, with no improvement. The app uses the beta `AnthropicGoogleCloudClient` on Claude Models on Google Cloud (Anthropic managed), the Anthropic-operated Claude API reached through a Google Cloud project.

Here, a 404 `not_found_error` for a model means that the organization doesn't have access to that model, and the fix is to use another model. Decorating the name won't help, because model IDs on this platform are the Claude API's own, with no prefix and no `@` date separator. The developer removes the retry loop and switches to a model that the organization can use, for example `claude-sonnet-5-6` if it has access to that one.